**Q: If an MCP server SDK lets me register a skill directory, what does it take off my plate? Do I still compute hashes by hand?**

Under the non-normative SDK guidelines of SEP-2640, the MCP Skills Extension proposal (created 2026-04-23), the SDK computes them. A skill is a directory containing at least a `SKILL.md` file, and once you register one, an SDK following the guidelines does five jobs:

- It reads the `SKILL.md` frontmatter to populate resource metadata.
- It serves file content when a client calls `resources/read`.
- It answers `skills/get`, and also `skills/list` where the server's skill set is bounded.
- It computes entry digests and sizes from the registered files.
- It warns you when a registered skill exceeds the extension's limits.

Note the condition on enumeration: the SDK handles `skills/list` only when the set of skills is bounded.